How does an agent in Claude Managed Agents find its persistent memory inside the sandbox? Its system prompt contains a note that describes every mounted directory and points the agent to it. That note is inserted automatically, without the developer writing it, whenever a memory store (the beta feature that holds text documents across sessions) is attached to the session and mounted.